The eval-audit-and-sweep skill from Anthropic's "Picking the Right Model" workshop includes the audit check "Token and context limits won't clip any task". Claude is told to find the longest prompt and the longest plausible correct answer in the task set and compare them with the configured context window and output-token cap. A model that runs out of output budget mid-answer is marked wrong for a harness-config reason rather than a capability one, and the cut-off is easy to misread as the model choosing to stop. The checklist calls this especially common in agentic evals, where the trajectory grows over many turns.